To build evals for a real-estate listing writer, an engineer wants to pull three things from production traffic: the instructions Claude was given, the agent's notes about the property, and the text that came back. He has traces but doesn't know which fields to query.

With OpenTelemetry tracing for the Claude API in Full content mode, which includes prompts and responses, all three are on one span, or trace step: the `anthropic.messages.create` server span that the API emits for a Messages API request. The attributes are:

* `gen_ai.system_instructions` for the system prompt
* `gen_ai.input.messages` for the messages in the request
* `gen_ai.output.messages` for the response

The default Metadata only mode omits prompts and responses, so his destination must use Full content. He should also check `anthropic.content.truncated`; when it is `true`, the system prompt and earliest messages are the first parts dropped.